A product team runs three Claude API agents, each with a different complaint. Callers hold the line while the phone agent works, the research agent keeps searching without concluding, and the newsletter drafter writes far too much. Someone proposes one shared limit for all three.

A better approach is to choose the limit that matches each problem. Each unit pairs a stop, enforced from outside the model, with a signal that the model can see.

- **Seconds, when a user is waiting.** The phone agent gets a timeout in code and a clock shown to the model.
- **Calls, when loops are the risk.** The research agent gets a turn cap in code and a last-call message.
- **Tokens, when replies run long.** The drafter gets `max_tokens`, enforced by the API, and a task budget that the model paces itself to.

Each stop should sit above what healthy tasks need.